**Past, Present, Future: Rocket Money's View of Model Progress**

Rocket Money makes Rowan, a financial assistant built on Claude and reached by text message. The remarks of its leaders in a Q&A with Anthropic can be arranged in time.

**Before Rowan.** Aaron Dignan, VP of Product & AI, traced the choice of Claude to an earlier company, an AI automation platform where the co-founders had to integrate every company's models. He said Claude's approach to agentic engineering repeatedly yielded higher quality and reliability and was the most natural to build on. Consistency, the rate of development, and an aligned philosophical position added to the case. As he put it, "There are plenty of decent models out there, but who can we count on to reliably keep delivering progress?"

**At the time of the interview.** Chase Adams, VP of AI Engineering, observed that people across the industry call it great when an agent gets 70% of the way there. He said a focused product, where people care about correctness, involves far more complexity in keeping the agent from going off the rails. A generic harness hides that complexity, which is why Rocket Money built its system the way it did.

**The next couple of years.** Dignan said planning does not target only today's models. The team assumes a 10-20% improvement even without AGI or ASI (artificial superintelligence), then asks what managing money looks like under that assumption.

**Two or three years out.** To Dignan, it seems unrealistic that people will still pick up their phone and wonder what is happening with their money.

**Undated.** Adams offered what he called a counterintuitive belief: "by the time agents are good enough to be good enough, they won't need most of what we are doing now."